**Training and validating YOLO models with Claude**

Settings such as epochs, batch, imgsz and devices come up when training or fine-tuning an Ultralytics YOLO model, whether the run happens in local code, on cloud GPUs or in Ultralytics Platform. Training and validation use these commands and this method:

```
yolo train
yolo val
```

```python
model.train()
```

These topics, plus remote metric streaming, are the scope of `yolo-training` in the Ultralytics YOLO plugin on the Claude marketplace.